Requests per minute and tokens per minute are capped on the Claude API, and a specific algorithm carries out that rate limiting. A developer designing a client around those caps should know its name: the API uses a token bucket algorithm. Anthropic's Rate limits guide covers it together with usage tiers and requesting higher limits.